Before Terraform destroys a Slack channel resource to remove it from Claude Tag, the resource's deletion protection has to be switched off in an apply of its own. Placement matters here. Channel values such as `enabled` and `instructions` go in `settings`, while the protection switch sits outside it, directly on the `anthropic_beta_claude_tag_slack_channel` resource. Write `deletion_protection = false` there and run `terraform apply`. Anthropic's Terraform provider manages this resource through the beta Claude Tag API, which is restricted to Claude Enterprise organizations.